A structural biologist relocated his research app's data folder to `~/.claude-science` in Ubuntu, started the app again, and saw none of his projects. His instinct was to shuffle the folder around until they came back.

He was running the Linux version of the Claude Science app under Windows Subsystem for Linux (WSL). When it opens without a person's work after its data folder was moved to `~/.claude-science`, the cause is that the folder went inside `~/.claude-science` and kept its name. He should not move it again. The step to take is to leave the folder where it is and contact Claude support at https://support.claude.com/en/articles/9015913-how-to-get-support.

This concerns the standalone Claude Science app, which has closed. Access ended on December 16, 2026 (January 8, 2027 for Enterprise), and Claude Science is now part of Claude.